**Worked example: one bash tool session, from state to timeout**

This walkthrough follows a Python application using the Claude API bash tool (`bash_20250124`), in which the application runs the commands Claude requests. It keeps one bash process and detects the end of each command's output by a sentinel, a unique line printed after the command.

Suppose the requests are `cd /tmp`, then `echo 'Hello' > test.txt`, then `cat test.txt`. Because the session persists, the third command still runs in `/tmp`. Environment variables survive between commands in the same way.

The next command waits for input. It never completes, its sentinel never prints, and without a deadline the session would stay blocked forever. Here `session` is the application's shell object, whose `process` has its own process group, and `command` is the requested string:

```python
import concurrent.futures
import os
import signal

timeout = 30
with concurrent.futures.ThreadPoolExecutor(max_workers=1) as pool:
    future = pool.submit(session.execute_command, command)
    try:
        result = future.result(timeout=timeout)
    except concurrent.futures.TimeoutError:
        os.killpg(session.process.pid, signal.SIGKILL)
        session.restart()
        result = f"Error: command did not finish within {timeout} seconds"
```

After 30 seconds the group kill ends the shell and all processes the command spawned, and a new shell starts. The application then continues the conversation with this `user` message:

```json
{
  "role": "user",
  "content": [
    {
      "type": "tool_result",
      "tool_use_id": "toolu_01A09q90qw90lq917835lq9",
      "content": "Error: command did not finish within 30 seconds",
      "is_error": true
    }
  ]
}
```

The `tool_use_id` matches the `tool_use` block that asked for the hung command, and `is_error` marks that call as failed.